# Worked example: Claude Code timeouts on Google Cloud's Agent Platform

A team runs Claude Code against Google Cloud's Agent Platform and has two goals: retry an unanswered request after two minutes, and let a stream pause for longer than five minutes without being aborted.

On this provider neither the first-byte deadline nor the byte-level watchdog runs. Two timers remain: the event-level watchdog, which aborts after 300 seconds without a parsed response event, and the body idle timeout, which aborts after 5 minutes without bytes.

**Faster retries.** Without a first-byte deadline, `API_TIMEOUT_MS` is the control. A positive value under `300000` gets an unanswered request retried in less than 5 minutes. It limits waiting for response headers and doesn't cut off a response that is already streaming. The team first confirms that its longest header wait and longest non-streaming request both fit inside two minutes, because anything slower would time out again on every retry.

**Longer pauses.** The first attempt, `API_FORCE_IDLE_TIMEOUT=0`, turns off the body idle timeout (`1` would turn it on for every provider). Paused streams still abort, because the watchdogs run independently of that variable and must be raised or disabled separately. The team sets `CLAUDE_STREAM_IDLE_TIMEOUT_MS`, which applies to both watchdogs; values under 5 minutes become 5 minutes, and the byte-level watchdog, where it runs, is capped at 30 minutes.

```bash
export API_TIMEOUT_MS=120000
export CLAUDE_STREAM_IDLE_TIMEOUT_MS=600000
export API_FORCE_IDLE_TIMEOUT=0
```

On Claude Code v2.1.328 or later, a `CLAUDE_STREAM_IDLE_TIMEOUT_MS` above 5 minutes also lengthens the body idle timeout, up to 30 minutes, so the team can keep that timer on and drop the third line.